Showing what the agent said during a Claude Managed Agents session takes three steps in C#, using the beta types of the SDK: recognize the message event in the session's event stream, filter its content down to text blocks, and print each block's `.Text`. The event type to match is `BetaManagedAgentsAgentMessageEvent`, and the block type is `BetaManagedAgentsTextBlock`.

```csharp
await foreach (var e in stream.Enumerate())
{
    if (e.Value is BetaManagedAgentsAgentMessageEvent message)
        foreach (var block in message.Content.Select(b => b.Value).OfType<BetaManagedAgentsTextBlock>())
            Console.WriteLine(block.Text);
}
```